Your agent on self-hosted Claude Managed Agents is running, yet a whole group of its tools is absent. The session probably went ahead after failing to reach the server that provides them. Repair whatever broke the connection or the authentication first. Then message the session: a new turn prompts another attempt for most failed connections. Certain failures are never attempted again, so if that doesn't work, begin a fresh session. This sequence is how you reconnect an MCP server.